**I picked Opus for a coding job yesterday. Claude Enterprise resets me to the company default automatically, doesn't it?**

Only if your admin has turned on Always start with the default model. Otherwise the model selector remembers your last choice, so check it before beginning a task. The selector is visible in the interface.

Your organization sets a default model for new conversations, but you can still pick a different one, and the start of a task is the time to do it. As general guidance for Claude Enterprise users, Sonnet handles most everyday tasks well, while Opus is the choice for complex, multi-step work such as coding.